**Q: We turned on HIPAA for our Claude Enterprise org last week. Are Claude Code and Cowork under the BAA now, or is there another step?**

There's another step. Enabling HIPAA doesn't by itself bring Claude Code or Cowork under your Business Associate Agreement (BAA). Your Primary Owner also has to apply the HIPAA configuration to Claude Code (local mode) and Cowork (local mode).

Claude Code (local mode) refers to Claude Code in the terminal and in the Code tab of Claude Desktop. Cowork (local mode) refers to Cowork in Claude Desktop. At present, only organizations with an Anthropic account team can get this configuration. Once applied, it can't be removed by the Primary Owner, and cloud features such as Claude Code cloud sessions become unavailable.